# Code review: an image and egress change for `cma-sandboxes`

A pull request touches a team's deployment of Claude Managed Agents self-hosted sandboxes on GKE, installed with the `cma-sandboxes` Helm chart. It makes two changes. The first lowers `ANT_VERSION`, which selects the `ant` CLI release built into the sandbox image, to a release before 1.32.0. The second edits the chart's settings file, `cma-values.yaml`:

```yaml
egress:
  mode: fqdnGke
```

**Comment on `ANT_VERSION`: blocking.** Please revert this. The worker in the Kubernetes sandbox recipe has a floor of `ant` 1.32.0. That release is the first one that reads a work item's secret payload from `ANTHROPIC_WORK_SECRET_FILE` and the first that runs without an environment key. A passing image build proves nothing here, because an older `ANT_VERSION` produces an image whose worker refuses to start. The value pinned in `sandboxes/image/Dockerfile` of the anthropic-cli repository satisfies the requirement. Restore that pin, or choose any release from 1.32.0 onward.

**Comment on `egress.mode`: needs acknowledgement before merge.** The pull request description says that this mode controls everything a sandbox sends out. That overstates it, because `fqdnGke` has two known gaps. It applies no filtering to DNS lookups, so the names a sandbox resolves go unchecked by this mode. It also carries no list of excluded internal ranges. Please correct the description so that it names both gaps, and confirm that the owners of the cluster accept them for pods that run model-authored commands.

**Verdict:** changes requested. The version change cannot merge as written, and the egress change can merge once both gaps are recorded.